**Message threads after a server-side fallback**

Message threads leave out responses that the fallback model produces when a Claude API request uses server-side fallback and enables Resumable Messages (beta). This affects how a pause is handled. Should the fallback model's response pause, the resuming request needs two things: the resumption token from that response and the full conversation.